A vice president checking a junior's work notices that one acquisition in a company profile has no price, although she recalls seeing a figure for it in the database. She wonders when a profile may legitimately leave a price out.

In the anthropics/financial-services repository on GitHub, the Investment Banking / M&A reference for S&P Global's tear-sheet skill answers with what it calls a hard rule: "If the M&A tools return a transaction value, it must appear in the output." Downgrading a known deal value to "Undisclosed" is, in the reference's words, "a data integrity violation." The label "Undisclosed" is reserved for transactions where the tools genuinely return no value. The reference explains that deal values are expected in the M&A Activity part of the tear sheet, a one-to-two page company profile, and that bankers notice when they are missing.